**Threat model for Claude Code and Agent SDK deployments**

The threat model for deploying Claude Code or the Agent SDK is that an agent can take unintended actions. Two causes account for this: prompt injection, meaning instructions embedded in content the agent processes, and model error. Claude models are designed to resist this, and the system card for the deployed model gives evaluation details. Defense in depth, which means layering multiple controls, is still good practice.